The `outputConfig:` argument in the Anthropic PHP SDK carries the effort setting, which controls thinking depth on Claude Opus 5.6, Claude Sonnet 5.6 and Claude Opus 5.5. These models always think and reject a thinking budget with a 400, so effort is the control to use in its place. The default effort on all three is `medium`. Claude Opus 5 differs, with a default of `high`.